A Messages API request can list only a web fetch entry in `tools` and still have Claude run code that trims the pages it retrieves. No separate declaration is necessary, because the API switches on the code execution tool by itself. That automatic setup is what powers dynamic filtering, the web fetch capability offered by versions `web_fetch_20260209` and later with Claude Mythos Preview and Claude 4.6 or later models.

```json
{
  "tools": [
    {"type": "web_fetch_20260209", "name": "web_fetch"}
  ]
}
```